**JSON replies, extended thinking and streamed completions in mods**

A Claude Code mod, meaning extension code in a plugin, that needs a JSON reply passes `schema` to `$.model.complete`; one that wants extended thinking passes `thinking`. The result states which model produced the answer. For reading a completion in pieces while it is still being written, the call is `$.model.stream`. These capabilities date from version 2.1.333, released November 30, 2026.